# Worked Example: From Fork to Review in Claude Code Base Action

Suppose a developer wants to add a feature to Claude Code Base Action, the GitHub Action that runs Claude Code in GitHub Actions workflows. The steps below follow the project's contributing guide and keep its placeholder names.

The developer begins by forking the repository on GitHub. After that come the clone, the dependencies and the Anthropic API key:

```bash
git clone https://github.com/your-username/claude-code-base-action.git
cd claude-code-base-action
bun install
export ANTHROPIC_API_KEY="your-api-key-here"
```

Work happens on a new branch created from `main`. Once the edits are made, they are committed, here with the guide's example message:

```bash
git checkout -b feature/your-feature-name
git add .
git commit -m "feat: add new feature"
```

Three checks follow. The first runs all tests, the second type checks the code, and the third checks code formatting:

```bash
bun test
bun run typecheck
bun run format:check
```

If the formatting check finds problems, the separate script `bun run format` formats the code with Prettier.

Because this feature modifies the action, the developer also runs the local test script, `./test-local.sh`, and tries the change in a real GitHub Actions workflow. That means creating a test repository whose workflow points at the developer's branch:

```yaml
uses: your-username/claude-code-base-action@your-branch
```

To open the pull request, the developer pushes the branch:

```bash
git push origin feature/your-feature-name
```

Two steps remain after the pull request is created. The developer ensures that all CI checks pass and then requests review from the maintainers.